Educators taking AI Fluency for K-12 Educators on Claude Academy don't begin their values statement from a blank page. They already have a context document, started during The 4D Framework lesson, with ethical commitments added during Ethics & responsible AI use. Handing it to AI with a request for a short, clean version produces the first draft of what the course calls the personal AI value document.